**Which imports cover search results and tool turns?**

*Quick one: Anthropic Python SDK, a conversation with search results plus a tool call and its result. Which typed classes, and from which module?*

Import four helpers from `anthropic.types`. `SearchResultBlockParam` builds a citable search result, `TextBlockParam` a text block, `ToolUseBlockParam` the assistant's tool call, and `ToolResultBlockParam` your reply to that call.

```python
from anthropic.types import (
    SearchResultBlockParam,
    TextBlockParam,
    ToolResultBlockParam,
    ToolUseBlockParam,
)

call = ToolUseBlockParam(
    type="tool_use",
    id="toolu_01A09q90qw90lq917835lq9",
    name="search_knowledge_base",
    input={"query": "Acme Dashboard pricing plans"},
)

reply = ToolResultBlockParam(
    type="tool_result",
    tool_use_id="toolu_01A09q90qw90lq917835lq9",
    content=[
        SearchResultBlockParam(
            type="search_result",
            source="https://docs.company.com/pricing",
            title="Pricing Plans",
            content=[TextBlockParam(type="text", text="...")],
            citations={"enabled": True},
        )
    ],
)
```

Place `call` in an assistant message's `content` list and `reply` in the next user message of your Messages API request. Once a tool result holds a search result, all of its blocks must be search results.